Fewer and shorter rounds of reasoning mean fewer billed output tokens on the Claude API, and a developer can ask for exactly that. The risk falls on difficult work, where less reasoning may produce a weaker result. A side-by-side test on the application's real prompts shows whether the saving is worth taking. The control that makes Claude think less often and more briefly is a lower effort level.